Anthropic's Preserved thinking page has the final say on which edits to conversation history are valid on the Claude API. Its authority matters for cost work because two other Anthropic resources, the cost guide and the cookbook, contain client-side recipes for pruning history, and those recipes do not account for preserved thinking. A prune taken from either one needs to be checked against the Preserved thinking page before it is adopted.